**Our Sentry autofix setup was opening pull requests just fine, and now sessions die with `mcp_authentication_failed_error`. We haven't touched anything on our side. What happened?**

When this error follows fixes that used to work, the OAuth refresh has failed. In the Sentry autofix quickstart for Claude Managed Agents, that points to a revoked grant or to the Sentry session behind the grant having lapsed. To see which step fails, validate the vault credential, and then sign in again to repair it:

```bash
ant beta:vaults:credentials mcp-oauth-validate
npm run sentry-login
```

The first command shows the failing step, and the second stores a fresh credential.